When Anthropic has verified the identity of a plugin's developer, the Claude marketplace shows "Verified" as that plugin's developer tier. One listing carrying this tier is made by MegaScenes and separates songs from a user's MegaScenes library into instrumental and vocal files or six stems. That plugin is Vocal Remover.